A payer organization that wants its own rules for prior authorization decisions has three customization examples to consult: lenient mode, strict compliance mode and auto-approval mode. They sit alongside override authority rules, a decision logic flow with pseudocode, and the STRICT vs LENIENT policy matrix. All of this is in one editable file, `references/rubric.md`, belonging to `prior-auth-review-skill` in Anthropic's GitHub repository anthropics/healthcare.